**`IZoomVideoSDKRecordingConsentHandler` in the Zoom Video SDK**

`IZoomVideoSDKRecordingConsentHandler` is the object through which a participant answers a consent request, which may be needed when a Zoom Video SDK cloud recording starts. It is passed to the delegate callback `onCloudRecordingStatus`. Calling `accept()` accepts the recording. Calling `decline()` declines it, and the user will leave the session. The Zoom plugin's Windows guide (anthropics/knowledge-work-plugins) shows the two calls together as options:

```cpp
void onCloudRecordingStatus(RecordingStatus status,
                            IZoomVideoSDKRecordingConsentHandler* handler) override {
    if (handler) {
        // Options:
        handler->accept();   // Accept recording
        handler->decline();  // Decline (will leave session)
    }
}
```